**Where can I see how much each linked customer uses?**

*We've got our first few customers linked through Claude Platform OAuth, which is exciting! Is there a dashboard somewhere, or do I have to build my own per-customer view?*

The Claude Console has one. Go to the User profiles page at platform.claude.com/customers/user-profiles. A user profile is the record that you created in your organization to link a customer, and the page shows three figures for each one over the last 28 days: **Requests**, **Tokens** and **Your spend**. For another time window, click a profile, where you can view usage over the last 7, 28 or 90 days.

If you just want to know who is linked to a particular app, that app's **Overview** tab lists its linked customers too. Claude Platform OAuth is in beta, so behavior can change.